In Anthropic's anthropics/financial-services repository, the competitive-analysis skill gives Claude key metrics for retail and logistics when it builds a competitive landscape deck. Retail has three: same-store sales, inventory turns and sales per square foot. Logistics has four: volume, cost per unit, on-time delivery percentage and capacity utilization. Both rows belong to the skill's Step 0 table, whose metrics are meant to be used consistently across every competitor.